Two regional grocery chains have merged, and their engineers must combine two shelf-label copywriting tools into one. One side buys its infrastructure from Microsoft, the other from Google, and both want to keep Claude Sonnet 4.6 for now. They assume one camp will have to change vendors.

Neither has to, since Claude Sonnet 4.6 is offered on six platforms:

- Claude API
- Amazon Bedrock (bedrock-runtime)
- Claude Platform on AWS
- Microsoft Foundry
- Claude Models on Google Cloud (Google managed)
- Claude Models on Google Cloud (Anthropic managed)

The Microsoft-based team can reach the model through Microsoft Foundry. The Google-based team has two offerings to pick from, one managed by Google and one managed by Anthropic. Because Claude Sonnet 4.6 is a legacy model, the merged team should also consider Claude Sonnet 5.6, the current Sonnet model.